**Serving customers from a Team organization that has CVP**

Customer-facing services have to wait for Anthropic's external-use approval when they would run from a Claude Team organization holding elevated cyber access. The approval is for the particular service or product. The reason is scope: access on this plan covers the whole organization and cannot be confined to internal tasks. That organization-wide reach is how the Cyber Verification Program works on Team plans.